A Zoom App's backend can work out which user it is serving without going through OAuth. Zoom makes this possible by sending user and meeting context, in encrypted form, at the moment it loads the app's frontend. The partner-built Zoom plugin in Anthropic's knowledge-work-plugins GitHub repository explains in its Zoom Apps architecture reference that this context travels in an HTTP header named `X-Zoom-App-Context`.